Kwame has just run `claude update`, but several Claude Code background sessions were started before the upgrade and are still going. He was about to stop each one by hand and figure out how to start it again so that they use the new binary.

The Claude Code command `claude respawn` handles the restart. Given an ID, it restarts that background session whether the session is currently running or stopped:

```bash
claude respawn 7c5dcf5d
```

For Kwame's situation, `--all` is the better fit, because it restarts running sessions, for example to pick up an updated Claude Code binary:

```bash
claude respawn --all
```

The two forms differ in scope. `--all` applies to running sessions, so Kwame revives a stopped session by naming its ID.